**I'm auditing an agent's spend on the Claude API. Can you list every place where tool use puts extra tokens on the bill?**

There are four:

1. The `tools` parameter, which carries each tool's name, description and schema.
2. `tool_use` content blocks, which appear in both requests and responses.
3. `tool_result` content blocks, which appear in requests.
4. A special system prompt that enables tool use. The API includes it automatically when you use `tools`.

The fourth is easy to miss in an audit because you never write it yourself. Its size varies by model and by `tool_choice`; on Claude Opus 5.6 it is 285 tokens for `auto` or `none`. These tokens are added to the request's normal input and output tokens to calculate its total cost.